**The tool-call test in an MCP tunnel CA replacement**

The tool-call test checks a Claude Enterprise MCP tunnel by making a tool call through it. When you are replacing the certificate authority (CA) of a server certificate that you supplied, run it once each install serves the new certificate. A pass clears the final step: asking an Owner to revoke, under **Certificates**, the CA that has the old fingerprint. Without a pass, the old CA stays. A revoked CA breaks requests immediately on any install that is still using it.